**`fork` and `Fork`: what is copied and what is sent**

`fork` makes a copy of a Claude SDK message thread helper (beta header `message-threads-2026-08-12`), including the conversation, the fields and the request options. The call itself sends nothing. On its first turn, the copy sends the full conversation in a new create request, the request type that starts a server-side thread. From then on the two threads are independent.

```
thread.fork()      # default form, as in Python
thread.Fork()      # C#, Go
$thread->fork()    # PHP
thread.fork        # Ruby
```